**Q: How does invoice-chase decide who gets chased? Could it just remember that a customer tends to owe me money and write to them?**

It is told not to. The invoice-chase skill in Anthropic's Small Business plugin ties the recipient list to an accounts-receivable (AR) report, the record of which customers owe the business money. Its rule for Claude reads: "No reminder to anyone not in an AR report. Never from memory". A customer who doesn't appear in such a report gets no drafted reminder, and recollection is not an acceptable substitute. The skill lists this among the rules that stay the same when more invoice sources are added.